Some download failures should not be retried, and the Zoom plugin's Recording Download Pipeline guide treats HTTP 404 as one of them. When fetching a Zoom cloud recording fails with that status, the guide considers the error permanent. Its `downloadWithRetry` function tests `error.response?.status === 404` and, on a match, runs two statements:

```javascript
bail(new Error('Recording not found'));
return;
```

The first statement stops the retry loop with that error. It relies on `bail`, the function supplied by the Node.js `async-retry` package.